The WeTransfer plugin is a listing in the Claude marketplace that sends files from a chat through WeTransfer. It offers two ways to deliver them: the user can receive a shareable link, or the files can be emailed to recipients. In both cases the transfer is made with the user's own WeTransfer account.